Personal keys and service account keys in the Claude Console, the API keys that act as a user or as a service account, come with two scope options. A key can be scoped to one workspace. Alternatively, it can work on admin endpoints and across every workspace that its account can reach.